Zero data retention does not automatically extend to the current Opus on Claude Platform. Anthropic has to authorize the organization to use that model under zero data retention; without the authorization, data must be retained for 30 days. The model under this rule is Claude Opus 5.6. The current Sonnet, Claude Sonnet 5.6, takes on the other Opus 5.6 changes but is exempt from the retention condition.